**My JSON-RPC parser chokes on `notifications/tools/list_changed` because there's no `id`. Is the MCP server sending something malformed? What do I reply with?**

The message is valid, and you reply with nothing. Model Context Protocol (MCP) notifications follow JSON-RPC 2.0 notification semantics: they have no `id` field, and no response is expected or sent. An `id` is what pairs a request with its response, as in a `tools/call` request, so a message that gets no answer leaves it out.

Have your parser accept messages without an `id`. In version 2026-07-28, don't mistake `io.modelcontextprotocol/subscriptionId` in `_meta` for a request ID awaiting a reply; it identifies the subscription behind the notification. If your client then wants the new tools, it sends a separate `tools/list` request with its own `id`.